A freight-quoting agent stores each customer turn as a plain string, and its history is full of rate lookups and their results. The developer wants the growing history reused between calls but sees nowhere on a string to attach a marker.

For an explicit breakpoint in Claude Messages API prompt caching, `cache_control` goes on a content block. Write the final user message's content as a list of blocks, shown here in Python:

```python
final_message = {
    "role": "user",
    "content": [
        {
            "type": "text",
            "text": "Quote the same route for two pallets.",
            "cache_control": {"type": "ephemeral"},
        }
    ],
}
```

That marker caches the conversation up to this point. The history before it can include `tool_use` blocks (Claude's function calls) and `tool_result` blocks (what the app returned), so the rate lookups are covered. On each later request, move the marker to the new final message so the conversation is cached incrementally as it progresses.